**Billing address and tax jurisdiction in Claude**

The billing address on a paid Claude account determines the account's tax jurisdiction, meaning the place whose tax rules apply to the subscription. The address is one of the account's billing details, and it can be viewed or updated. Updates to billing details apply only to future billing cycles, so a changed address does not alter invoices that have already been completed.